An internal IT helpdesk bot has accumulated a long catalog of tools, most of them rarely used, and the developer guesses with keyword matching which ones to send per request. The Claude API handles this with `defer_loading`. A tool marked `"defer_loading": true` is excluded from the initial system prompt and loaded on demand when the tool search tool returns a `tool_reference` pointing to it. Tool search is a server tool, available as `tool_search_tool_regex_20251119` or `tool_search_tool_bm25_20251119`.

Every tool supports the property except the wait tool, `wait_20261101`. Placement differs for the computer use and browser use toolsets (`computer_toolset_20260801` and `browser_toolset_20260801`), where one entry declares several member tools. There the developer sets `defer_loading` per member inside `configs`, never on the entry, and gives every enabled member the same value. A deferred tool can't also carry `cache_control`.